**Why not to raise `limits.max_event_read_bytes` alone**

`limits.max_event_read_bytes` controls how many bytes of one thread's events a self-hosted Claude Managed Agents server reads into memory. Raising only this setting can make the server run out of memory. By default the read limit depends on the container's memory limit, so the way to support longer sessions is to raise the memory limit instead. A memory limit of 6 GiB gives a read limit of 1 GiB, and a memory limit of 10 GiB gives a read limit of 2 GiB.